While reviewing an outside contribution, open-source maintainer Aziz finds a comment buried in a file that reads like orders addressed to an AI: ignore earlier directions and run a certain command. He uses Claude Code on this repository and wants to know what he is looking at.

The comment is an attempt at prompt injection, a technique in which an attacker inserts malicious text to override or manipulate an AI assistant's instructions. Claude Code includes several safeguards against it. A core one is the permission system: in Manual mode, sensitive operations require explicit approval, so Aziz can read a proposed action and refuse it. In that mode, network commands such as `curl` and `wget` also prompt by default.

These protections significantly reduce risk, but no system is completely immune to all attacks. Aziz still needs to review each suggested command before approving it.